`glob` and `grep` are the two pattern-based tools in `agent_toolset_20260401`, the prebuilt toolset of Claude Managed Agents. The `glob` tool does fast file pattern matching using glob patterns. The `grep` tool does text search using regex patterns. They differ in what they match, files or text, and in the pattern syntax they take.